**I've run deal reviews for years and they always depend on our own sales methodology. How does Salesforce in Claude review a deal, and can it produce a close plan?**

Pointed at an opportunity, Salesforce in Claude scores the deal against your team's methodology. The score considers qualification gaps, stakeholders the seller hasn't met, and factors that put the close date at risk. If you ask it to keep going, Claude drafts the business case and a dated mutual close plan, fills in the qualification fields, and adds the missing stakeholders as contact roles. All of it is saved to the opportunity once it has been approved.